# Audit memo: four services that never set effort

A search of our repositories found four services that call the Claude Messages API without `output_config.effort`, the setting that governs how many tokens the model spends. Each one therefore runs at its model's default level.

| Service | Model | Level it gets |
| --- | --- | --- |
| Pull-request fixer | Claude Opus 4.7 | `high` |
| Market summaries | Claude Opus 5.5 | `medium` |
| Meeting-notes writer | Claude Sonnet 5.6 | `medium` |
| Ticket router | Claude Haiku 5.5 | `medium` |

**Pull-request fixer: change it.** Claude Opus 4.7 and Claude Opus 4.8 fall back to `high`, one step under the `xhigh` recommended for coding and agentic work. Passing `output_config={"effort": "xhigh"}` in Python overrides the default.

**Market summaries: test it.** This service came from Claude Opus 5, where a missing `effort` (`Effort` in C# and Go) means `high`, as on earlier Opus models. The upgrade moved it down a level. `medium` is the recommended start on Claude Opus 5.5, but several of its five levels should be tried on our own tasks.

**Meeting-notes writer: test it.** Earlier Sonnet models with effort support default one level higher than Claude Sonnet 5.6, and its levels are calibrated differently from those of Claude Sonnet 5.5, so our old results need a rerun. If some turns need more effort, per-message effort on supported platforms changes the level mid-conversation and keeps the prompt cache.

**Ticket router: leave it.** Routing, like classification and extraction, is the high-volume, latency-sensitive work that Claude Haiku 5.5 is meant for. The model has all five levels, and `medium` is its suggested start for most work, agentic coding included. We would move to `high` for knowledge work, longer agent tasks or strict instruction following.